# `Ignoring N permissions.allow entries from ... this workspace has not been trusted`

This is one of Claude Code's configuration warnings. It means that Claude Code found `permissions.allow` entries but is ignoring them, and it gives the reason: the workspace has not been trusted. `N` stands for the number of entries being ignored. Claude Code keeps disregarding a workspace's `permissions.allow` entries until that workspace has been trusted.